When a long response from Claude Code goes out over Telegram in several pieces, each piece can either be threaded under the user's message or sent standalone. The Telegram plugin offers three choices: thread just the opening piece (`first`, which is the default), thread each of them (`all`), or thread none (`off`). The choice is recorded in `~/.claude/channels/telegram/access.json` under the key `replyToMode`.

```jsonc
// Threading on chunked replies: first | all | off
"replyToMode": "first"
```